Five steps lead from raw user research to a finished synthesis in Anthropic's product-management plugin. Inputs are gathered first and then processed. Themes and patterns are identified next, the synthesis itself is generated fourth, and a final review-and-extend step closes the sequence. This is the workflow laid out in the plugin's synthesize-research skill, published on GitHub in anthropics/knowledge-work-plugins.